An infrastructure administrator named Nadia routes her company's Claude Code traffic through an LLM gateway, where models are exposed under the company's own alias names. Developers report that their long conversations get summarized at a size that doesn't match the model they believe they are using.

The alias is worth checking. Claude Code can assume the wrong context window for a custom model ID, and an LLM gateway alias is one example of such an ID. The context window holds everything Claude knows about a session, and the point where automatic compaction summarizes the conversation depends on the model and configuration. Claude Code allows the window to be corrected for a gateway or custom model ID, so Nadia can fix the assumed size for her alias.